Yusuf is writing an internal cheat sheet for new hires at his accounting firm. He wants to show them how to recognise the tools Claude has for clients' Square accounts, starting with names that mention setup, status and mappings.

The Numbers Game – Square plugin (NumbersGame MCP Square in the Claude marketplace) provides 24 tools, and every name begins with the prefix `square_`. Seven of them go at the top of his sheet:

```
square_onboarding_assess
square_setup_accounts
square_status
square_list_locations
square_list_catalog
square_get_revenue_mappings
square_remove_revenue_mapping
```

The shared prefix gives Yusuf an easy rule to teach: all 24 of this plugin's tools start the same way. He notes the spelling carefully, since `square_get_revenue_mappings` is plural while `square_remove_revenue_mapping` is singular.